A rewritten prompt raises the accuracy of a Claude app that spots bug reports among incoming messages. What the headline leaves unsaid is how the gain came about. The new prompt may flag more cautiously, gaining precision but missing real bugs and so losing recall, or it may flag unrelated messages at a different rate, moving the false-positive rate. With labeled positives and negatives in the dataset, that blind spot comes from collapsing grades into a single number.